The token counting endpoint lets you estimate a Claude request's input tokens before sending it, including the overhead of `computer_toolset_20260801` or `browser_toolset_20260801`. It is useful because the published overheads for these computer use and browser use toolsets, about 4,500 and about 6,600 input tokens with default members, are approximate and shift with the model and the enabled members. After the request completes, the response's `usage` reports the exact count.